Before approving a nightly job, a security reviewer named Odile raises a concern. Outside contributors supply the repository addresses and subdirectory paths in the marketplace file, and the job passes them to shell commands. Could a crafted value reach an unexpected server or inject a command?

The job is `bump-plugin-shas`, a composite action in `anthropics/claude-plugins-community` that refreshes pinned plugin SHAs. Its README describes its security posture as the same as step 30 of the companion `validate-plugins` action. Contributor-controlled `url` and `path` values are validated against a host allowlist and a metacharacter blocklist before any shell use.

The allowlist comes from the `allowed-hosts` input, which defaults to `github.com gitlab.com bitbucket.org` and is the same SSRF (server-side request forgery) allowlist that `validate-plugins` uses. These safety predicates are reused from `validate-plugins/lib/common.sh`.